**Making `/cost` and telemetry agree with a gateway's spend meter**

An administrator who wants the costs that Claude Code reports to line up with the spend meter of a Claude apps gateway needs both sides to use the same rates. Release 2.1.268 of Claude Code, dated September 10, 2026, added a way to do that: the gateway delivered its rates to signed-in clients through managed settings, which brought `/cost` and telemetry into agreement with the meter. This delivery happened when `gateway.yaml` contained a `pricing:` entry.